**Giving Claude Docs to only some groups, or turning it off**

An organization that wants only certain groups to write documents with Claude Docs can arrange that on an Enterprise plan, where owners restrict the feature using custom roles. Switching Claude Docs on or off is possible on both Team and Enterprise plans, and it's a job for an Owner or Primary Owner. They'll find the control in Organization settings > Artifacts.